**Which Command or Page Do You Need Next? A Lookup for Claude API Cost Work**

Partway through a `/claude-api cost-optimize` pass, four situations send you to a resource outside the report you are writing.

**A tradeoff lever is stuck without an eval.** Tradeoff levers, such as lower `effort`, budgets or a different model, exchange cost for intelligence, and one that still needs an eval stays a proposal. The workflow includes a minimal eval recipe. For a fuller eval than that recipe, use `/claude-api build-eval`, and name it as the eval prerequisite in the report's next steps.

**The eval now exists.** Choose between two routes. To test the levers that the cost pass already shortlisted, let the workflow's validation step measure that shortlist against the eval. To have a search run for you, use this command and goal:

```
/claude-api hillclimb
Goal: Cut cost per request
```

**The plan rewrites earlier turns, `system` or `tools`.** An agent loop that prunes old results on the client side is a typical case. Anthropic's Preserved thinking page is required whenever such a lever is in the plan, and it decides which history edits are valid. The client-side prune recipes in the cost guide and the cookbook do not account for it. On models that run the preserved-thinking check, editing earlier turns on the client invalidates later thinking.

**You want a complete example to run.** Open Anthropic's cookbook "Cost optimization on the Claude API" at `https://platform.claude.com/cookbook/cost-optimization-cost-optimization`. It works through the cost-optimization workflow from start to finish in runnable form.